**Turning off one Claude Code subagent from the command line**

You can stop Claude from starting a given subagent with the Agent tool by naming it on the command line when you run Claude Code, instead of writing a deny rule in a settings file. The rule keeps the format that `permissions.deny` uses, `Agent(` followed by the subagent's name and a closing parenthesis, and it goes to the `--disallowedTools` flag. For the built-in Explore subagent:

```bash
claude --disallowedTools "Agent(Explore)"
```